# How to Bring the Claude Cookbook Zoom Tool Into Your Python Project

The zoom tool in the Claude Cookbook notebook "Giving Claude a zoom tool for reading fine image detail" lets Claude request a magnified crop of an image region. Its schema and implementation live in one self-contained cell that can be copied as is.

**1. Cover the dependencies.** The cell needs only Pillow, plus the anthropic SDK for type annotations. Its imports are:

```python
import base64
import math
from io import BytesIO
from anthropic.types import ImageBlockParam, TextBlockParam, ToolParam
from PIL import Image as PILImage
```

**2. Find your model's resolution tier.** High-resolution-tier models, such as claude-fable-5 and claude-sonnet-5, accept up to 2576 pixels on a side and 4784 visual tokens per image, where one visual token is one 28×28-pixel patch. Standard-tier models stop at 1568 pixels per side and 1568 visual tokens.

**3. Set the two constants to match.** The cell ships with high-resolution values:

```python
MAX_EDGE = 2576    # high-resolution tier
MAX_TOKENS = 4784  # high-resolution tier
```

For a standard-tier model, use these instead:

```python
MAX_EDGE = 1568
MAX_TOKENS = 1568
```

Revisit both constants whenever you switch to a model on a different tier, since they are the default limits for the cell's size calculations.

**4. Keep the coordinate convention.** A zoom request arrives as two corners in pixels, (x1, y1) and (x2, y2). The origin (0, 0) sits at the image's top-left corner. Moving right increases x, and moving down increases y. Any code you add around the tool should read those four numbers the same way.